**I serve an MCP server from inside my self-hosted Claude Managed Agents sandbox. Whose permissions does it get, and how bad could a rogue tool call be?**

An MCP server or custom tool served from the sandbox runs with the worker's permissions. More generally, tools execute in your sandbox with whatever rights your process holds, so the worst case for a rogue call is everything that process can do. You shrink that blast radius in two ways: apply least privilege to the process user, and mount only the directories that the tools require. Anthropic's security boundary ends at the sandbox, which leaves isolating tool executions from one another inside it to you. Self-hosted sandboxes are in beta.